The Kubernetes team at a grocery wholesaler has a deployment window booked for connecting a private supplier-pricing server to claude.ai. Nobody on the team holds an Owner role there, and they have no tokens to deploy with.

Setting up an MCP tunnel in Claude Enterprise, which brings a private Model Context Protocol (MCP) server into claude.ai as a custom connector, passes between two groups in a fixed order:

1. An Owner, meaning a member with the Owner or Primary Owner role, creates the tunnel and its tokens under **Organization settings > Tunnels** (`https://claude.ai/admin-settings/tunnels`).
2. The infrastructure team takes those tokens and runs the tunnel stack in its own network.
3. The Owner adds the connector under **Organization settings > Connectors**.

The wholesaler therefore needs an Owner both before and after the deployment window. These steps assume that Anthropic has already turned on tunnels for the organization.